**Reading a request body backward: how an async test run is recorded**

The Claude Messages API request below comes last in a conversation where a coding agent used async tools to run a 4-minute `run_tests` tool. The earlier requests can be reconstructed from it.

```json
{
  "model": "claude-opus-5-6",
  "max_tokens": 16000,
  "tools": [
    {
      "name": "run_tests",
      "description": "Run the test suite of one package. A run takes minutes.",
      "input_schema": { "type": "object", "properties": { "package": { "type": "string" } }, "required": ["package"] }
    },
    { "type": "wait_20261101", "name": "wait" }
  ],
  "messages": [
    { "role": "user", "content": "Run the tests of the api package and tell me what failed." },
    { "role": "assistant", "content": [
      { "type": "tool_use", "id": "toolu_01", "name": "run_tests", "input": { "package": "api" } }
    ] },
    { "role": "user", "content": [
      { "type": "tool_result", "tool_use_id": "toolu_01", "content": "Started job 12. The tests are still running.", "status": "running" }
    ] },
    { "role": "assistant", "content": [
      { "type": "text", "text": "The tests are running." },
      { "type": "tool_use", "id": "toolu_02", "name": "wait", "input": {} }
    ] },
    { "role": "user", "content": [
      { "type": "tool_result", "tool_use_id": "toolu_02", "content": "A result arrived." },
      { "type": "tool_result", "tool_use_id": "toolu_01", "content": "227 passed, 1 failed: test_login" }
    ] }
  ]
}
```

**Count the `user` messages.** There are three, one for each request. The first request carried the task, the second added the running result immediately, and the third followed 4 minutes later, when the tests were done.

**Start at the bottom.** The final message holds a pair of results. One answers the `wait` call, and the other is a second result for `run_tests` that reports the failure in `test_login`.

**Follow `toolu_01`.** Two `tool_result` blocks point at this ID. The earlier one has `status: "running"`, and that field is what made the call async. The later one carries the outcome.

**Look at `tools`.** The `run_tests` entry is an ordinary custom tool definition with no async setting, because none is needed. The entry for the wait tool is the required addition. The feature needs no beta header of its own either.